**One of our engineers belongs to two of our Claude Enterprise organizations. I pulled her saved instructions from both through the Compliance API and got identical text. I thought those were set per organization, so is my script mixing up the results?**

Your script is probably fine, because identical text is the expected result. The beta endpoint `GET /v1/compliance/organizations/{org_uuid}/user_preferences` reports two account-level settings: `conversation_preferences` (**Instructions for Claude** in claude.ai) and `cowork_global_instructions` (**Global instructions** in Cowork). They belong to the person's account, so the Compliance API returns the same text under every Claude Enterprise organization she is a member of. If you merge results from several organizations, expect her instructions to repeat.